# Decision guide: does this Claude Code mod message need action?

Messages about mods in Claude Code differ in what they ask of you. Four of them are sorted here.

**`stopped · type a message to continue`: no fix needed.** This toast follows a turn that you stopped, for example with Esc. A mod then tried to begin work by itself and Claude Code blocked it. Mods can start work again once you send a message, and some of the work returns unprompted. For anything that doesn't, ask again or rerun the mod's command.

**`a hook changed this call's input after auto mode reviewed it`: no change unless Claude flags one.** Some interactive terminal sessions and VS Code sessions use this wording when auto mode denies a tool call whose input a hook altered. The repeated call keeps the mod's first change. A `tool.call` hook still runs on it, though a further change is dropped. Edit the mod only if Claude's reply says auto mode couldn't check the call.

**`hooks: ui.render (AbovePrompt) refused: a row past the limits of the band; nothing was drawn`: shrink the trees.** The rows that mods draw above the prompt are too large together for the band's limits. The final words aren't literal, since the rows that fit are still drawn.

**`hooks: mods that run in the hooks worker are off for this session: it crashed 3 times`: reload.** The worker thread that installed mods share stopped three times with no single mod identified as the cause. Every mod that isn't built in was unloaded, your organization's included. All interactive sessions show this line in the transcript. Run `/reload-plugins` to bring the mods back.